**Metadata that makes express admin setup appear**

Listing `ema_issuer:manage` among the scopes in authorization server metadata is the first thing a connector builder verifies when Claude offers no way to start express admin setup. The second check applies only when the connector relies on Claude's Client ID Metadata Document: `none` has to be among the values of `token_endpoint_auth_methods_supported`. These checks troubleshoot a missing **Connect** button in the auto-connect setup for Enterprise Managed Auth, a feature of Claude Team and Enterprise plans.